**Building a nightly batch job in Java on Claude Managed Agents. It runs about forty tasks. Is that forty agents?**

No, it's one agent and forty sessions, assuming the tasks share a configuration. An agent in Claude Managed Agents is a persistent object that holds the model, system prompt and tools. You create it once and refer to it by ID from then on.

In the Anthropic Java SDK, where these calls live under `client.beta()`, that means calling `client.beta().agents().create` a single time and storing the ID that it returns. Every later `client.beta().sessions().create` call gets that stored ID, tonight and on the nights that follow. Keep the create call in your setup step so that the batch loop only opens sessions.